Refactoring a function that is already visible can be finished in a single response, while fanning out across items or reading multiple files suits several subagents launched in one turn. Writing that distinction into the prompt steers Claude Opus 4.8, which by default tends to spawn fewer subagents. A toy coding prompt might say: "Do not spawn a subagent for work you can complete directly in a single response (e.g. refactoring a function you can already see). Spawn multiple subagents in the same turn when fanning out across items or reading multiple files."